**Q: I'm building a web app on the Zoom Video SDK and I have the Zoom plugin for Claude. Does it have anything on specific frameworks, or only general SDK material?**

It has framework-specific material. The Zoom plugin is a partner-built Claude plugin in Anthropic's knowledge-work-plugins GitHub repository, meant for planning, building and debugging Zoom integrations. Its video-sdk skill includes a web reference titled "Framework Integrations", which describes itself as "Official quickstarts and patterns for popular frameworks." The file is at `partner-built/zoom-plugin/skills/video-sdk/web/examples/framework-integrations.md`.

For Next.js, the reference covers both the App Router and the Pages Router. It links the official quickstart repository and shows a project layout, server-side token generation, client components and warnings about server-side rendering.